PocketSmith Complete Access, a Claude marketplace connector for the PocketSmith personal finance software, covers forward planning as well as past spending. It draws on PocketSmith's forecasting engine to predict future cashflow and net worth. It also lets the user manage budget events, which PocketSmith's listing describes as the events "that map out your future", all under the heading "Plan ahead".